A newly added branch for a Claude API error code that never runs often points to its position in the handler. If a branch for the HTTP status sits above it, or if Python's catch-all for error responses, `anthropic.APIStatusError`, comes earlier, that wider branch takes the error first. Moving the code-specific branch above every wider one solves the problem. The Claude API SDKs expect this arrangement: keep a narrow case before a broad one.